**I made my own output style for Claude Code, but when I run /output-style from the mobile app it acts like the style doesn't exist. Did it get deleted?**

That reply doesn't mean it was deleted. When `/output-style` comes from the mobile app or web through Remote Control, or arrives in a message relayed into the session, Claude Code lists and selects built-in styles only, since such a turn might not come from the account owner. Naming a custom style gets the same answer as naming one that doesn't exist. Whenever the command lists styles or doesn't recognize a name, it adds a notice beginning `Custom output styles can't be selected over Remote Control or from a relayed message.` Built-in styles still work there, for example `/output-style concise`.